**Q: Doesn't `git -c` win over everything? I expected it to change the allowed protocols in my Claude Code self-hosted runner hook.**

It wins over configuration pairs only. Inside a `checkout` or `post-session` hook on v2.1.280 or later, a `git -c` option overrides a `GIT_CONFIG_KEY_n` pair, whether the runner set it or you did. For example, `git -c commit.gpgsign=false commit` leaves that commit unsigned.

Three environment variables are out of its reach: `GIT_ALLOW_PROTOCOL`, `GIT_SSH_COMMAND` and `GIT_ASKPASS`. Git reads those ahead of any configuration. To change them, set them in the runner's environment, and the runner leaves them as you set them. Self-hosted environments are in public beta on Team and Enterprise plans.